To keep requests short, a log-forensics chat tool shortens old log excerpts in earlier turns before each call. Its developers assemble the `messages` array by hand and are about to move from Claude Mythos 5.1 to Claude Mythos 5.2.

That habit needs testing first. Claude Mythos 5.2 returns a 400 error when a request fails the prefix check, which catches changes to `system`, `tools` or earlier messages followed by sending thinking blocks back. On Amazon Bedrock, this error is a breaking change from Claude Mythos 5.1.

Run a session against `claude-mythos-5-2` with the `thinking-binding-controls-2026-08-01` beta header and `prefix_mismatch_behavior: "drop_block"`, log `input_transformations`, and fix every `prefix_binding_mismatch` entry. Then make the history append-only: add new turns at the end and leave earlier ones alone. An append-only history also keeps the prompt cache warm.